Mei teaches a data class in a university lab where the Windows network blocks certificate revocation lookups. Her students' curl-based install of Claude Code keeps failing with `CRYPT_E_NO_REVOCATION_CHECK`, and she wants a command for the handout that sidesteps curl's check altogether.

Two installers do that. The first is the PowerShell installer, which must be run in PowerShell:

```powershell
irm https://claude.ai/install.ps1 | iex
```

It fetches files through .NET, and an unreachable revocation server does not make it fail. The second is WinGet, which involves no curl at all:

```powershell
winget install Anthropic.ClaudeCode
```

Either command lets the class install Claude Code on Windows without depending on curl's revocation lookup, and without adding any flag to a curl command.